An `allowRead` entry that is itself a symlink gets special handling in Anthropic Sandbox Runtime (srt) on Linux. It is bound back at its own name, so the target's path stays hidden and its contents are reachable only through that name. If a `denyRead` entry or a credential mask overlaps the target (at it, inside it, or covering it), the deny wins and the name is absent inside the sandbox. The denied directory the carve-out is restored into, anything above it, and entries that deny nothing do not count as overlaps.